The incident state diagram in `ONBOARD.md` of Anthropic's oncall-kit applies to channels that run the lifecycle sweep, a scheduled check for abandoned incidents. An incident becomes `active` when a human declares it. It goes from `stale` back to `active` when a human posts an update, from `active` to `mitigated` when a human ships a fix, and from `mitigated` back to `active` if the symptom comes back. The final state, `resolved`, follows when a human confirms that a mitigated incident is done or closes an active or stale one.